`CobrowseSDK-Quickstart` is the official quickstart for Zoom's Cobrowse SDK. It is one of two Cobrowse SDK samples named in the repository list of the partner-built Zoom plugin, which is part of Anthropic's `knowledge-work-plugins` repository. The second sample, `cobrowsesdk-auth-endpoint-sample`, handles JWT generation for Cobrowse. Both are published by Zoom under github.com/zoom.